**Cost memo: caching a product catalog for a Claude Haiku 5.5 tagger**

Our tagger sends the same 40,000-token catalog with each short product description, so every prompt stays below 100,000 tokens. Prompt caching charges for a cache write when content is stored and for a cache read when it is reused. Claude Haiku 5.5 prices both by prompt length, per million tokens (MTok):

| Item | Prompt up to 100,000 tokens | Prompt over 100,000 tokens |
| :-- | :-- | :-- |
| Input | $0.10 | $0.50 |
| Output | $0.50 | $2.50 |
| 5-minute cache write | $0.125 | $0.625 |
| 1-hour cache write | $0.20 | $1 |
| Cache read | $0.01 | $0.05 |

The catalog is 0.04 MTok. At the lower tier it costs $0.004 as ordinary input, $0.005 as a 5-minute write, $0.008 as a 1-hour write, and $0.0004 as a read. Fifty reads come to $0.02, against $0.20 for sending it uncached fifty times.

The 1M token context window of Claude Haiku 5.5 leaves room for a much bigger catalog, but every rate in the table is five times higher for prompts over 100,000 tokens.

If we change models, the read ratio must be looked up again. Claude Haiku 5.5 charges 10% of base input for a read. Claude Sonnet 5.6, Claude Sonnet 5.5, Claude Opus 5.6, and Claude Opus 5.5 charge 5%. Claude Fable 5.2, Claude Fable 5.1, Claude Mythos 5.2, and Claude Mythos 5.1 charge 2.5%.